**If I submit my plugin at claude.ai/directory/manage, it ends up in `claude-plugins-official`, correct? I figured that they were the same thing.**

They are separate. The developer portal at claude.ai/directory/manage is where you submit to Anthropic's directory, the catalog that people browse on claude.ai and in Cowork to add plugins and connectors. `claude-plugins-official` is Anthropic's official marketplace for Claude Code plugins, and it doesn't accept submissions through that portal.

If your goal is reaching Claude Code users, two routes are open. A directory listing reaches them too, and you can also publish through your own marketplace, a `.claude-plugin/marketplace.json` file added to a git repository, with no submission form.